Priya leads quality assurance for a small online bookshop. Half her week goes to patching browser tests that broke after a redesign, and the other half to reading recorded results to decide what needs attention. She wants Claude to help with both jobs.

The Cypress plugin, listed in the Claude marketplace on claude.com, covers the two sides of that work. Its listing reads: "Create, update, and fix Cypress tests. Connect to Cypress Cloud to see test results and use data to manage your test suite." The first part addresses her broken tests, since Claude can write new ones, change existing ones and repair failing ones. The second part addresses the results, which Claude reaches through Cypress Cloud. To set it up, Priya opens the listing at https://claude.com/marketplace/plugins/cypress and chooses "Add to Claude".